**Layout of the video-sdk/web skill**

The video-sdk/web skill of the partner-built Zoom plugin (anthropics/knowledge-work-plugins) documents the Zoom Video SDK for Web in four folders. `concepts/` holds the SDK architecture pattern and a 4-level singleton hierarchy guide for navigating the SDK. `examples/` covers session join, video rendering, screen share, event handling, chat, command channel, recording, transcription, React hooks and framework integrations. `troubleshooting/` contains the common issues guide, and `references/` contains the web API reference and the events reference.